A civil rights clinic supervisor is drafting her engagement materials and is unsure whether clients should be told that students use AI on their matters. She wants to know what to read before deciding.

Anthropic's `legal-clinic` plugin, in the claude-for-legal repository, makes this one of the preconditions in its `cold-start-interview` setup skill. For client consent and disclosure of AI-assisted work, the skill directs the clinic to review:

- ABA Formal Opinion 512 (2024)
- the state bar's AI guidance, if any exists
- Model Rules of Professional Conduct 1.1 (competence), 1.4 (communication), 1.6 (confidentiality) and 5.3 (supervision of nonlawyer assistance)

After that review, the clinic decides whether and how it discloses AI use to clients and documents the practice. The skill leaves the decision with the clinic. Claude captures the supervisor's answer, and flags the item in the plugin config if it is still unresolved.